Most activity that happens while Anthropic's Compliance API is disabled never reaches the Activity Feed, the API's record of organization-wide events. A single category departs from that rule. Its events go on being recorded through the off period, stay unreadable until the API is re-enabled, and then come back from the Activity Feed. These are Access Transparency events, and the behavior applies only to organizations that are enrolled in Access Transparency.